Students using a database-tutoring chat see stuttering text: an answer stops at "An ind", then continues as "An indAn index speeds up". The developer is considering string matching to strip the overlap.

The app uses Resumable Messages, the Claude API beta (header `resumption-2026-10-08`) for resuming paused responses, and the stream already marks the overlap. A resuming request sends the incomplete block again from its start. Each `content_block_delta` has `replayed` set to `true` for output the paused response already returned, and `false` for new output:

```sse
event: content_block_delta
data: {"type": "content_block_delta", "index": 0, "replayed": true, "delta": {"type": "text_delta", "text": "An ind"}}

event: content_block_delta
data: {"type": "content_block_delta", "index": 0, "replayed": false, "delta": {"type": "text_delta", "text": "ex speeds up"}}
```

The chat window should skip a replayed delta if the student has already seen that text.